The rate limits of the Claude Messages API apply to each model class and track three quantities: requests per minute (RPM), input tokens per minute (ITPM), and output tokens per minute (OTPM). Exceeding a single one is enough to trigger a 429 error, even when the other two still have room. The error describes which of the rate limits was exceeded, so a developer can tell whether request count, input volume, or output volume caused it.